A math interventionist keeps receiving "modified" worksheets that swap in smaller numbers and trim a few steps. Her students finish them and still cannot do the grade-level problem, so she wants supports that lead somewhere.

Rule R3, teach-up via named prerequisite, in the math reference of Anthropic's `k12-lesson-differentiation` skill says below-level scaffolds route students up to grade-level work and are grounded in a named prerequisite, meaning a specific earlier concept or standard. They are not to be "just easier." The reference gives Claude an approved pattern: "Below-level uses [visual model] to surface the [concept] from [prior standard]; students apply that representation to the grade-level problem." It marks the other pattern as wrong: "Below-level uses simpler numbers / shorter text / fewer steps." The interventionist's old worksheets match the rejected pattern, because they name no prior concept and never return to the grade-level problem.